The current Claude lineup has three models besides Claude Opus 5.6, each with 1M context and 128K synchronous max output. Claude Fable 5.2 costs $8 / $40 per million input / output tokens, defaults to `high` effort on the Claude API, and has a June 2026 reliable knowledge cutoff. Claude Sonnet 5.6 costs $2 / $10, with `medium` effort and an October 2026 cutoff. Claude Haiku 5.5 starts from $0.10 / $0.50, with `medium` effort and a June 2026 cutoff. Fable 5.2 and Sonnet 5.6 are listed as "Adaptive (always on)" for thinking, and Haiku 5.5 as "Adaptive".